**Q: I'm about to choose my final binder designs. What has to be finished before I commit, according to the binder-gauntlet skill?**

In its order of work for when time is short, the binder-gauntlet skill (anthropics/life-sciences repository) sets two steps before the final pick. First, complete A1 (re-prediction of the complex) and A2 (monomer refold) on every design still kept, including with the predictor that was held back from selection, and apply the A4 consensus rule. That rule is stated before looking at the results and applied uniformly. Second, run three checks on the leads: A9 (native-context checks such as glycosylation sites and the full extracellular region), A6 (the specificity and cross-reactivity panel) and A7 (binding-dead control mutants). A1 and A2 cover the whole surviving set, while A9, A6 and A7 apply to the leads.